Logic that is specific to the Zoom Video SDK should be isolated in one layer of an iOS app, according to the design guidance in the video-sdk skill of the partner-built Zoom plugin for Claude. The SwiftUI or UIKit interface talks to that layer, and the layer is what calls the Zoom Video SDK for iOS. The guidance calls it a coordinator/store layer, which corresponds to the Session Store / Coordinator in the plugin's recommended architecture.